**I expected permissions on `slab/` and `media/`, but I'm also seeing paths like `safeguards-data/slab/` in my Enterprise Frontier Safeguards setup. Is that a mistake?**

That's intended. For customer-owned storage on Amazon S3 in the Enterprise Frontier Safeguards beta, five of the seven IAM roles that give Anthropic access to your bucket have their permissions repeated for the same prefixes under `safeguards-data/`. Those five are the roles ending in `ingest`, `read`, `maintenance`, `media-erasure`, and `verify`. A role that can work under `slab/`, for example, has the same rights under `safeguards-data/slab/`. The bucket policy and the bucket's lifecycle rules apply to the `safeguards-data/` prefixes as well.